# Sales Navigator Guide by Khalid Saidi: an overview

Sales Navigator Guide by Khalid Saidi is a plugin in the Claude marketplace, found at claude.com/marketplace/plugins/guide-for-sales-navigator. Its subject is a product from another company, LinkedIn Sales Navigator, and the plugin describes itself as an independent guide to that product. The listing states the relationship in one sentence: "Not affiliated with LinkedIn."

According to the listing, the guide spans these areas of Sales Navigator:

- prospecting
- lists
- messaging
- CRM integrations, where CRM stands for customer relationship management
- admin and billing

All of this material has a stated origin. It comes from paraphrased notes on the Sales Navigator help articles, which means the guide conveys those articles in restated form. A reader therefore has two separate things to keep in mind about the plugin: LinkedIn is not behind it, and its content is a paraphrase of the help articles.

Under the heading "What's included", the marketplace page names two components. The first, Guide for Sales Navigator, connects to skills.khalidsaidi.com. The second is called linkedin-sales-navigator. These names are similar to the name of the plugin itself and are easy to mix up. Sales Navigator Guide is the plugin as a whole, Guide for Sales Navigator is the part that makes the connection to skills.khalidsaidi.com, and linkedin-sales-navigator is the other part packaged alongside it. The page also carries an "Add to Claude" link, which opens in a new tab.